**Q: I've done the STDIO weather server in Java. Is there a sample that runs over HTTP and covers more than tools?**

Look at `starter-webflux-server` in the spring-projects/spring-ai-examples repository on GitHub: https://github.com/spring-projects/spring-ai-examples/tree/main/model-context-protocol/weather/starter-webflux-server

This Spring AI example demonstrates an HTTP-based Model Context Protocol (MCP) server in Java, built with the WebFlux starter. It shows how to define and register all three main MCP capability types through Spring Boot's auto-configuration:

- Tools are functions that the LLM can call, with user approval.
- Resources are file-like data that clients can read, such as API responses or file contents.
- Prompts are pre-written templates that help users accomplish specific tasks.

To serve the example over Streamable HTTP, set `spring.ai.mcp.server.protocol=STREAMABLE`.